An auction house's cataloguing tool uploads lot photos, starts a Claude Managed Agents conversation for each sale, and signs in to a pricing service. Having moved the agent definition into Git, the developer looks for file formats for those three pieces as well.

There are none. `ant apply`, the `ant` CLI's sync command (version 2.18.0 or later), manages agents, environments, skills, memory stores, vaults and deployments, but it does not manage sessions, uploaded files or credentials. Each has its own route. Uploads use `ant files upload` with `--file` and a bare path. Credentials are added with `ant beta:vaults:credentials create` or an SDK. Sessions are created per task, usually by application code through an SDK, or from a shell with the IDs recorded in `claude-lock.json`:

```sh
ant beta:sessions create --agent "$AGENT_ID" --environment-id "$ENV_ID" --title "Task"
```